**Pasted a command from a chat message and `bash` refused it instantly. It looks harmless.**

*Self-hosted Claude Managed Agents with the `always_ask` permission policy. The agent ran my pasted text and no approval request ever reached me.*

What you can see may not be the whole command. Under `always_ask`, the server denies a `bash` call without prompting when the command holds invisible or control characters, because some of those characters can hide text. Pasted non-breaking spaces are a likely cause, which fits your case, and Windows line endings are another. If the command really needs such characters, have the agent write them as escape sequences instead of including them literally, and then let it try the call again.